**Meeting minutes (example): planning Claude usage after the autumn 2025 releases**

*Held in late November 2025. Present: engineering, finance.*

**Item 1: models in old jobs.** Engineering reported two legacy jobs. The one that called a Claude Sonnet 3.5 model had been failing since October 28, 2025, when those models were retired and all requests to them began to return an error. The other used Claude Sonnet 3.7, whose deprecation was announced on the same date. Both jobs were assigned a migration.

**Item 2: replacement candidates.** Claude Sonnet 4.5, launched on September 29, 2025, had been introduced as Anthropic's best model at that point for complex agents and coding, so it was proposed for the code-fixing agent. For the high-volume tagging job the group proposed Claude Haiku 4.5. That model launched on October 15, 2025 as the fastest and most intelligent Haiku to date, intended for real-time applications, high-volume processing, and cost-sensitive deployments requiring strong reasoning.

**Item 3: global endpoint pricing.** Finance asked whether the pricing introduced on September 29, 2025 touched the company's spend. It covered Amazon Bedrock and Vertex AI. The company's traffic went to the Claude API, whose pricing was unaffected.

**Item 4: the subsidiary on Azure.** Claude in Microsoft Foundry had been open to Azure customers since November 18, 2025, with Azure billing and OAuth authentication. Engineering listed what it offered at launch: the full Messages API, including extended thinking, prompt caching in 5-minute and 1-hour forms, PDF support, the Files API, Agent Skills and tool use. The subsidiary agreed to start a trial there.